**After running a dozen sessions against my Managed Agents agent, I'm curious: do those conversations stick around, and who gets rid of them?**

They stay, and removing them is up to you. In Claude Managed Agents (currently in beta), a session is a stateful resource, meaning that it holds on to its state instead of being a one-off request and response. The transcript of each session persists until you delete it, so a dozen sessions that you never deleted still have a dozen stored transcripts. On zero data retention (ZDR), Managed Agents is not eligible, and the sole exception is self-hosted Managed Agents under Legacy ZDR.